Five tool names appear under "Tools" on one Thomson Reuters listing in the Claude marketplace. They are `start_cocounsel_chat`, `ask_cocounsel`, `upload_file`, `list_cocounsel_files`, and `get_cocounsel_output`. Each is written in lowercase with underscores between the words. Together they make up the set of tools listed for the CoCounsel Legal connector, which brings Thomson Reuters CoCounsel Legal into Claude.